A new attorney in a retailer's legal department inherits a lawsuit with three counts. He asks for one chart covering "the usual contract claims" and is surprised that several questions come first.

Step 1 of the civil mode in the `/claim-chart` skill, part of the litigation-legal plugin in Anthropic's claude-for-legal repository, tells Claude to settle four things before mapping evidence. The first is the cause of action or defense, and multiple counts are charted separately, so each of his three counts gets its own chart. The second is the side. The third is the jurisdiction, meaning both state and court, because elements and pattern-instruction language vary by jurisdiction. The fourth is the pleading: Claude is told to load the complaint, counterclaim or answer so that the chart "tracks the counts actually pleaded, not a generic version."